A consultant keeps several client codebases side by side on one laptop and wants Claude Code to stay inside whichever one is open. His firm's managed settings, which usually win over his own files, leave outside access unblocked.

He can tighten this himself with two permission keys:

```json
{
  "permissions": {
    "blockReadsOutsideWorkingDirectories": true,
    "blockWritesOutsideWorkingDirectories": true
  }
}
```

Claude Code honors `true` for both from any scope, even when a managed source sets `false`. Putting them in `~/.claude/settings.json` covers every project on the machine, while `.claude/settings.local.json` covers one project for him alone.

The version requirements differ. `permissions.blockReadsOutsideWorkingDirectories` needs Claude Code v2.1.257 or later, and `permissions.blockWritesOutsideWorkingDirectories` needs v2.1.314 or later.